# Questions and answers: relaying approval through `classifierContext`

`classifierContext` is a field that a Claude Code `PostToolUse` hook (v2.1.236 or later) returns to send the auto mode classifier a short note about a tool call's result.

**My plugin's hook says the user approved the action. Is that enough?**
No. Notes from hooks in plugins, settings files, skills and agent frontmatter are unverified, application-provided context and never establish user intent. The classifier compares any claim of approval or request with what the user wrote in the conversation.

**Is a relayed statement ever treated as the user's intent?**
It may be, when an application embedding Claude Code registers the hook as an in-process Agent SDK TypeScript callback and returns the note during the live session. The statement can then satisfy a consent requirement that the classifier would accept from a user's message.

**Can such a callback unlock more than the user could?**
It can't. A block that the user's own message couldn't lift stays in place.

**Does that standing last?**
After a session resumes, restored notes are unverified. The combined note is also unverified when a TypeScript callback and a hook configured in Claude Code both annotate one call.

**Why did my note disappear when the hook also rewrote the output?**
A note that describes output replaced through `updatedToolOutput` belongs in the same response as that field. Claude Code drops it if the rewrite is rejected or if another hook's rewrite takes its place.

**What if my hook returns only a note?**
Another hook rewriting the output doesn't stop its delivery.